Whether someone actually said or agreed to something, what was said or decided and why, and what keeps coming up are questions that the Grain meeting record can be asked. In the Claude marketplace plugin Meeting Memory by Grain, the listing directs such questions to a component that replies from that record with cited evidence. Its name is what-did-we-say.